# Annotated configuration: the identity half of `federated-ci`

The `anthropics/terraform-provider-anthropic` repository contains an example named `organization/federated-ci`. It gives a team a workspace, a service account holding the developer role in that workspace, a federation issuer, and a federation rule. With the issuer and rule in place, the team's GitHub Actions workflows act as the service account on the Claude API without storing a credential. These blocks, based on that example, cover the workspace and the account:

```hcl
resource "anthropic_workspace" "research" {
  name = "research"
}

resource "anthropic_service_account" "ci" {
  name        = "research-ci"
  description = "Deploys the research team's agents from CI."

  lifecycle {
    create_before_destroy = true
  }
}

resource "anthropic_workspace_service_account" "ci" {
  workspace_id       = anthropic_workspace.research.id
  service_account_id = anthropic_service_account.ci.id
  workspace_role     = "workspace_developer"
}
```

**No `provider` lines.** Each block runs through the default provider block. Sign in with `ant auth login --profile admin --scope org:admin` before applying.

**No second provider block.** An aliased block becomes necessary only when the same configuration also manages Managed Agents resources in a workspace that already exists. A configuration limited to the workspace, account, issuer, and rule does without one.

**The `lifecycle` block.** Changing the account's `name` is not an in-place edit, because Terraform replaces the account. The API will not archive the old account while the federation rule still targets it. Setting `create_before_destroy = true` covers that situation.

**The membership.** `anthropic_workspace_service_account` is a separate resource that joins the account to the workspace. It takes the two IDs and a `workspace_role`, which is `"workspace_developer"` here.